# Worked example: finding a minimum ClaudeForFoundationModels version for a Fable project

**Problem.** A team builds on ClaudeForFoundationModels, the project in the `anthropics/ClaudeForFoundationModels` repository. It plans to use a Fable model and to attribute its requests to a user profile. Two plans are on the table: plan A uses `claude-fable-5-1`, and plan B uses Fable 5.2. What is the earliest version that suits each plan?

**Method.** Write down the release that added each requirement, then take the latest release on the list.

**Shared requirement.** Attributing requests to a user profile was added in version 0.2.0, dated 2026-09-09. Both plans start from that floor.

**Plan A.** The model `claude-fable-5-1` was also a 0.2.0 addition, arriving next to `claude-fable-5`. Both requirements point to one release, so the answer is 0.2.0. Swapping in `claude-fable-5` would leave the answer unchanged.

**Plan B.** Fable 5.2 was not among the September additions. It arrived on 2026-12-21 in version 0.2.4, which added Opus 5.6 and Sonnet 5.6 as well. The list now holds 0.2.0 for user profile attribution and 0.2.4 for the model, and the later entry wins: 0.2.4.

**Check for a common slip.** Seeing that 0.2.0 introduced Fable models, a reader might assume it covered every Fable version. It named two, `claude-fable-5` and `claude-fable-5-1`; Fable 5.2 came four releases afterwards.

**Caveat for both plans.** A team coming from a 0.1 version crosses the breaking change in 0.2.0, which adopted Xcode 27 beta 5 and replayed assistant turns (the model's replies) as the API sent them.